To narrow the set of models that Claude Code users are able to choose from, set `availableModels`. To switch extended thinking off across all sessions, the key to reach for is `alwaysThinkingEnabled`. Neither control is reserved for administrators: Claude Code reads both from user, project and local settings as well as from settings managed by the organization.